Row 5 of the decision table in the Compliance API's daily Security posture check is where `oauth_conditional_access` lands on run 2 of a sample pair of runs. Run 1 found an attestation with nothing stored and saved a row 10 placeholder, a stand-in for the missing activity. Run 2 compares that placeholder with the same response, `state` still `review_due`. The verdict is Expected, and you act once on `review_due`.